A hobbyist writing a plant-watering advisor has two spare machines: an Arm box with four CPUs and a small x86-64 virtual machine with one. She assumes that the Arm box is unsupported and that the tiny one is hopeless.

Both can run the Docker Compose stack of self-hosted Claude Managed Agents, the single-machine development setup. The stack calls for a host with at least two CPUs, either x86-64 or Arm, so the Arm box qualifies as it stands.

A smaller host takes one extra setting. When she creates `.env`, the file beside `docker-compose.yml` that Compose reads the stack's secrets from, she sets `CMA_SANDBOX_CPUS` to the host's CPU count. For the one-CPU machine, the line is:

```text
CMA_SANDBOX_CPUS=1
```